The code style of Claude Cookbooks, as set in the CLAUDE.md of anthropics/claude-cookbooks, names Ruff as the formatter, sets the line length at 100 characters and calls for double quotes. Notebooks are treated more loosely in three areas: mid-file imports (rule E402), redefinitions (rule F811) and variable naming (rules N803 and N806) all have relaxed rules there.